**Storing and checking passwords as hashes**

So that the database receives a hash and not the password itself, the authentication example in Anthropic's "Scaling agentic coding across your organization" encodes the password as UTF-8, hashes it with a salt from `bcrypt.gensalt()` and decodes the result to a string. Registration does this to `password`, and a reset does it to `new_password`:

```python
password_hash = bcrypt.hashpw(new_password.encode('utf-8'), bcrypt.gensalt()).decode('utf-8')
```

Verification during login encodes both values and calls `bcrypt.checkpw(password.encode('utf-8'), password_hash.encode('utf-8'))`. All of this code belongs to the guide's sample `AuthSystem` class.